`aws iam enable-outbound-web-identity-federation` is the command that fixes one specific failure on Claude Platform on AWS. Use it when every request returns `"Outbound web identity federation is disabled for your account"`. It has to be run once for each AWS account.

```bash
aws iam enable-outbound-web-identity-federation
```